**How the Claude quickstarts maintainers see which quickstarts are run**

To learn which quickstarts people run, the maintainers of anthropics/claude-quickstarts rely on a label attached to each Managed Agent that a quickstart creates. The label names the quickstart's directory in this form:

```
claude-quickstarts/<quickstart-directory>
```

One example is `claude-quickstarts/chat-sdk`. Contributors place it in the `agents.create` call, in `ant apply` frontmatter or in `agent.yaml`. The repository's CLAUDE.md makes this mandatory for every such agent, and the field that holds the value is `metadata.anthropic_cookbook`.